A wrong OAuth client ID under in-app Google sign-in and a credentials file without valid Google credentials are different problems, yet both are what to look for behind the same error in Claude Desktop on 3P. The setting is a connection to Claude Models on Google Cloud (Anthropic managed), where Anthropic operates the Claude API and billing runs through Google Cloud. An administrator identifies the authentication method in use and checks the matching item when the error reads `invalid_client`.